`character.cpp` and `stats.h` are two files in the `src/` folder of the claude-desktop-buddy firmware, the code behind Anthropic's example ESP32 desk pet. `character.cpp` decodes and renders GIFs; the device shows GIFs when a custom character replaces an ASCII pet. `stats.h` holds the stats, settings, owner and species choice, which are backed by NVS, the storage to which the choice of pet persists.

```
src/
  character.cpp  — GIF decode + render
  stats.h        — NVS-backed stats, settings, owner, species choice
```